A quality engineer likes the clean look of the Claude for Manufacturing report pages and asks whether the problem-solving write-up owed to a customer could be given the same appearance.

The plugin's artifact style guide says no: "Never restyle a controlled document into the house look." The house look is the visual system shared by the plugin's HTML pages. Controlled documents are listed as an NCR (nonconformance report), an 8D, a quote, a supplier RFQ package and a trade study memo. Each has a plant-specific or customer-specific shape, captured during the `onboarding` skill, and each goes in the plant's own template. The guide's example is a quality manager's 8D that goes to a customer against a contractual format. House styling it, the guide says, "would be wrong, not nicer."